If your message box has no "Chat" and "Cowork" options, you are on the new Claude experience, and your standing instructions, such as tone or output format, affect every conversation. This combined experience is rolling out to Pro, Max and Ultra plans, and reaches Team (in beta) and Enterprise plans where Chat and Cowork unified is turned on. Look under Settings > Your Claude, or Settings > Account in the older layout, where Claude Cowork's Global instructions are part of Instructions for Claude.